A re-rendered system prompt or tool list that persists past a model switch breaks preserved thinking on the Claude API. Examples are a fallback banner that stays in `system` from then on, and a prompt that depends on which model answered last. The new text reaches Claude Fable 5.1 together with `thinking` blocks minted under the old text. The first Claude Fable 5.1 turn after the change reports `system_rerendered`, `tool_set_changed` or `tool_schema_changed`. On a downgrade, the older model's turn in between reports only the model drop.